When only the finished reply matters, as in a script that generates a report and uses it once it is whole, a streamed request in the Claude API Rust SDK shrinks to two statements. No events are iterated. The first statement opens the stream with `accumulate()` ahead of `.await`, and the second awaits `final_message()`, which returns the complete message.

```rust
let mut stream = client
    .messages()
    .create_stream(params)
    .accumulate()
    .await?;
let message = stream.final_message().await?;
println!("{} output tokens", message.usage.output_tokens);
```